Claude auto-connect is enabled one connector at a time. For each supported connector, meaning the link between Claude and an app, an admin turns it on by choosing Claude as the identity source. Neither an identity provider nor single sign-on is needed in Claude for this to work, although that statement is subject to each app's own requirements.